Before a review, an advisor may need a meeting-ready summary of the alternative investments of a client, household, IRA, trust, or named account. The data for it, the alts book, is pulled from three alternative-investment platforms: iCapital, Addepar and CAIS. In the Claude Cowork plugin Claude for Financial Advisors, which is for financial professional use only, the skill that prepares this brief is called alts-brief.